Months ago, an Owner at a concert-venue group typed the OAuth URLs for the stage-rigging MCP server into its connector. The developer has since switched approach and edited the discovery documents so that they send Claude to the identity provider's tunnel hostname. Is waiting a few minutes enough?

Not for this connector. For Claude Enterprise to use split metadata through an MCP tunnel, the connector must have **Tunnel OAuth configuration**, the setting that holds those typed URLs, turned off. The step depends on the starting point:

- **Setting on**, as at the venue group: an Owner removes the connector and adds it again with the setting off. Members have to connect again.
- **No connector yet:** an Owner adds one with the setting off.
- **Any other connector:** wait 5 minutes, so that Claude reads the metadata again at the next sign-in.